When a news aggregator shuts down an old summarization worker, its teardown script tries to retire the worker's machine identity on Claude Platform and receives a `400` response.

The cause is ordering. In Workload Identity Federation (WIF), a federation rule binds an issuer (a registered OIDC identity provider) to a service account (a non-human identity). The Admin API returns `400` for archiving an issuer or a service account while a live rule references it, so the rule must be archived first. In the Python SDK, with an `org:admin` OAuth token in `ANTHROPIC_AUTH_TOKEN`:

```python
client = anthropic.Anthropic()

client.organization.federation.rules.archive("fdrl_01ABCDEFabcdef0123456789XY")
client.organization.service_accounts.archive("svac_01ABCDEFabcdef0123456789XY")
client.organization.federation.issuers.archive("fdis_01ABCDEFabcdef0123456789XY")
```

If several live rules reference the same issuer or service account, each one has to be archived. For an issuer, `client.organization.federation.rules.list(issuer_id="fdis_01ABCDEFabcdef0123456789XY")` finds its rules.